Three models, Claude Opus 5, Claude Sonnet 5.5, and Claude Haiku 5.5, refuse `xhigh` and `max` effort when thinking has been turned off. Someone searching logs for these failures should look for 400 responses of type `invalid_request_error` from the Claude API. The remedy is an effort of `high` or lower, or adaptive thinking (omit `thinking`, or send `{"type": "adaptive"}`). With the requested effort filled in for `{level}`, the message in the logs reads:

```text
output_config.effort '{level}' is not supported when thinking is disabled on this model. Use effort 'high' or below, or enable thinking.
```